A privacy counsel who also handles AI governance is installing two plugins from Anthropic's claude-for-legal repository on a busy afternoon. Since many questions seem to repeat, she asks whether one combined setup conversation could cover both privacy and AI.

The cold-start-interview skill of the ai-governance-legal plugin, which runs the AI governance setup interview, tells Claude not to merge it with the privacy plugin's interview. The skill concedes that the overlap is real: PIAs (privacy impact assessments), vendor assessments and policy frameworks come up in both. Its stated reason for keeping them apart is that the orientation is different enough that running them together loses sharpness. If both plugins are being set up, Claude is to run the interviews sequentially. She would complete one interview and then begin the other, with the AI governance one started by `/ai-governance-legal:cold-start-interview`.